Tracer provider registration is the step that turns on OpenTelemetry tracing for Claude API calls made with the Anthropic Python SDK. A tracer provider is the OpenTelemetry object through which spans (timed records of operations) are created, and `trace.set_tracer_provider(provider)` registers it. Order matters: the registration has to run before the first call you want traced. After that, an ordinary `Anthropic()` client is enough.

```python
from anthropic import Anthropic
from opentelemetry import trace
from opentelemetry.sdk.trace import TracerProvider
from opentelemetry.sdk.trace.export import ConsoleSpanExporter, SimpleSpanProcessor

provider = TracerProvider()
provider.add_span_processor(SimpleSpanProcessor(ConsoleSpanExporter()))
trace.set_tracer_provider(provider)

client = Anthropic()
message = client.messages.create(
    model="claude-opus-5-6",
    max_tokens=1024,
    messages=[{"role": "user", "content": "Hello, Claude"}],
)
```